The only IT person at a community theater pasted a colleague's Kubernetes diagnostic into a terminal before remembering that the theater has no cluster. Its box-office assistant uses an MCP tunnel in Claude Enterprise deployed with Docker Compose, and the goal is to learn whether traffic to Anthropic really passes through the building's HTTP forward proxy.

The tunnel client's `doctor` command answers that by showing how the client connects to Anthropic. On Docker Compose, run it in the deployment directory:

```bash
docker compose exec tunnel-client /tunnel-client doctor --config /etc/tunnel-client/config.yaml
```

The config path differs from the one on Helm, which is `/etc/tunnel-client/config/tunnel-client-config.yaml`.

The check passes when both `relay.anthropic.com` hostnames have a `path` line naming the forward proxy and an `auth` line starting with `OK`. Any direct route to Anthropic should stay open until then.